Anyone preparing a CSV file for a bulk transaction upload to TRES Finance needs the precise column header names that the upload requires. Those names are recorded in a skill called `tres-upload-tx-header-validation`. It ships with `tres-finance-plugin`, the TRES Finance plugin for Claude Code, which is found in the GitHub repository anthropics/claude-plugins-community.